To test failure handling offline, the developer of a plant-care chat app writes a fake server that answers `{"error": "bad request"}`. The tests pass, yet the parser crashes on the first real failure.

The fake has the wrong shape. A Claude API error body has three top-level fields: `type`, set to `"error"`; `error`, an object with its own `type` and `message`; and `request_id`. A realistic fixture for a 400 looks like this:

```json
{
  "type": "error",
  "error": {
    "type": "invalid_request_error",
    "message": "max_tokens: Field required"
  },
  "request_id": "req_011CSHoEeqs5C35K2UUqR7Fy"
}
```

Because `type` appears twice, the parser has to read the right one. The outer field only marks the body as an error, while the inner `error.type` names the kind, here `invalid_request_error`. The explanation sits in `error.message`, and `request_id` is outside the `error` object, at the top level.